**My integration test deletes a Claude API user profile, immediately sends an inference request with its ID, and expects a 400. It fails. Bug?**

The test's assumption is too strict. After a delete, inference requests that carry the deleted `uprof_` ID can still succeed for up to about 10 minutes. Only after that window do they get a `400`, and that rejection comes from the platforms that check the ID on every request. To confirm the delete itself, retrieve the profile with `GET /v1/user_profiles/{id}`, which returns `404` for a deleted ID.

In production code, don't wait for the rejection to tell you anything. Whatever platform you're on, stop sending the ID once it's deleted.